Seven platforms for one API and three for the other: those counts summarize where Claude traffic can be recorded as traces with OpenTelemetry, a vendor-neutral standard. The count of seven, which is every supported platform, belongs to the Messages API. The count of three covers Claude Models on Google Cloud (Anthropic managed), Claude Platform on AWS and the Claude API, and it belongs to Managed Agents. No third API has OpenTelemetry support listed.